**Tracing a cache break to the first typed message**

Logs from a Claude API agent with thinking show a valid prompt cache through several tool-result turns, then an invalidated cache as soon as the user writes "Summarize that." The cause can be thinking block stripping. When the model does not preserve earlier thinking, a plain text user block drops every prior thinking block from context and invalidates the cache. Stripping happens on any model outside this group: Claude Fable and Claude Mythos models, Claude Haiku 5.5, Sonnet models from Claude Sonnet 4.6 onward, and Opus models from Claude Opus 4.5 onward.